An online shop owner asks her store assistant, built on `claude-opus-5-6`, to regenerate thumbnails for the whole catalog. It takes eight minutes. Meanwhile she wants a price corrected and asks which products sold out, but the current build ignores her until the images are done.

Async tools on the Claude Messages API suit this. The application declares the wait tool (`{ "type": "wait_20261101", "name": "wait" }`) and answers the thumbnail call immediately with a `tool_result` carrying `status: "running"`. While that call stays open, Claude can do three things:

- call other tools, such as `update_price`, which the application answers as usual
- tell the owner what's happening
- reply to her next message

If Claude is calling other tools when the thumbnails finish, their result goes in the next message that the application sends, as another `tool_result` for the original call.